**We have a requests channel in Slack, and people keep forgetting to tag Claude. Can it just start working on each new post?**

Yes, with a caveat. In Claude Tag, set the channel's **How Claude participates** setting to **Start a thread session for every top-level message**. When a workspace member posts a new top-level message, Claude starts a working session in a thread under it, whether the message tags Claude or not. A working session is where Claude handles a request that needs investigation, tools, or a longer exchange, posting its work in the thread.

The option applies to new top-level messages from workspace members, and despite the word "every" in its name, some messages don't start a session.